**Q: I have an MCP server on my own network and want Claude to call it. What's the quickest way to try that locally?**

Use the `/create-docker-mcp-tunnel [deployment-dir]` command from the mcp-tunnels plugin, which lives in the anthropics/claude-plugins-official repository on GitHub. It drives the MCP tunnels quickstart end to end, taking you from zero to Claude calling a private MCP server through an Anthropic-operated tunnel. The setup runs on Docker Compose with manually supplied credentials, which the command describes as the shortest path for local testing.

The one argument is optional and sets the deployment directory, where the setup's files are written. If you pass no path, the command uses `./mcp-tunnel`.